An audio-mastering service has a tool that polls a render queue every few seconds until a track is ready. Its developer notices polling timers and confirmation dialogs that linger after the client has given up on the call.

The client is built on the reference custom tool loop for Claude Managed Agents in TypeScript (beta sessions API, `@anthropic-ai/sdk` 1.19.0 or later). The developer writes two functions for it: `callTool` runs a custom tool, and `approvedByUser` asks a person for permission. In the simple streaming loop they take `(name, input)`. In the reference loop both take an `AbortSignal` as a third argument and should stop when it aborts:

```typescript
const approved = await approvedByUser(call.name, call.input, signal);
const text = await callTool(call.name, call.input, signal);
```

Inside the polling tool, the signal can be handed to each wait:

```typescript
import { setTimeout as sleep } from "node:timers/promises";
await sleep(10_000, undefined, { signal });
```

The dialog should likewise close on abort.